**Code review: telemetry launch script for Claude Code**

The author's stated aim is a dashboard of Claude Code usage by repository, account, plan and workflow name, fed by OpenTelemetry.

```bash
export CLAUDE_CODE_ENABLE_TELEMETRY=1
export OTEL_METRICS_EXPORTER=otlp
export OTEL_LOGS_EXPORTER=otlp
export OTEL_EXPORTER_OTLP_PROTOCOL=grpc
export OTEL_EXPORTER_OTLP_ENDPOINT=http://localhost:4317
export OTEL_METRICS_INCLUDE_ACCOUNT_UUID=true
claude
```

**Blocking: the repository panel will be empty.** `vcs.repository.url.full`, `vcs.owner.name`, `vcs.repository.name` and `vcs.provider.name` are off by default. Add `OTEL_METRICS_INCLUDE_REPOSITORY=true` and run v2.1.269 or later. The values are derived from the repository's `origin` remote. Two other attributes are opt-in as well: `app.version` through `OTEL_METRICS_INCLUDE_VERSION` and `app.entrypoint` through `OTEL_METRICS_INCLUDE_ENTRYPOINT`.

**Blocking: our own workflows will all read `custom`.** The event attribute `workflow.name` carries the workflow script's `meta.name` next to `workflow.run_id`. A built-in name is shown verbatim when the unmodified built-in script runs. User-authored names, edited copies of built-ins included, are swapped for `custom` unless `OTEL_LOG_TOOL_DETAILS=1` is set. Build that panel on events, as the attribute never reaches metrics.

**Minor: the account line is redundant.** `OTEL_METRICS_INCLUDE_ACCOUNT_UUID` already defaults to true. It controls two attributes for authenticated users: `user.account_uuid`, the account UUID, and `user.account_id`, the tagged form such as `user_01BWBeN28...` that matches Anthropic admin APIs.

**Note: the plan panel needs no variable but will have gaps.** From v2.1.317, `anthropic.plan` is included when available, and only for sessions using a claude.ai sign-in. Its values are `pro`, `max`, `team` and `enterprise`. `anthropic.seat_type` is narrower, needing a claude.ai Team or Enterprise sign-in, and reports `premium`, `standard`, `usage_based` or `other`.